**`[Stopped after 10 tool-use turns]`**

`[Stopped after 10 tool-use turns]` is a message from the Rust client in the Model Context Protocol (MCP) "Build an MCP client" tutorial. It signals that the query reached `MAX_TOOL_TURNS`, the constant that caps how many rounds of tool calls a single query may use. For workflows that need more rounds, raise the value of that constant.